**I'm new to Claude Code desktop and all the tool activity is a lot to read. Is there a way to see less of it, or more when I need detail?**

The Claude Code desktop app, as redesigned in April 2026, offers three view modes: Verbose, Normal and Summary. They let you dial the interface up or down. At one end you get full transparency into Claude's tool calls, meaning the actions Claude takes through its tools during a session. At the other end you see just the results. Anthropic introduced the modes as a way to customize the app for how you work.